An inventory report that Samuel built for his consulting firm shows exactly 20 of the tool packages Claude uses in Slack, though he knows admins have made far more.

Nothing is missing. Those packages are bundles, and lists in the Claude Tag API (beta, for organizations on a Claude Enterprise plan) return 20 items by default. His script read only the first page. To get the next one, it takes the `next_page` value from the response and sends it as the `page` parameter:

```bash
curl \
  "https://api.anthropic.com/v1/organizations/claude_tag/bundles?page=$NEXT_PAGE" \
  -H "x-api-key: $ANTHROPIC_API_KEY" \
  -H "anthropic-version: 2026-10-21" \
  -H "anthropic-beta: experimental-claude-tag-2026-10-21"
```

Here `NEXT_PAGE` holds that value, and the key has the `read:claude_tag` scope. He pages through a bundle's credentials, domain entries and targets the same way.